**Reporting a JSON-RPC error from an asynchronous MCP task**

When a JSON-RPC error stops a request that a server is executing as a task, the server puts the error details in the task's `error` field and sets the status to `failed`. Only JSON-RPC errors qualify, because the Model Context Protocol (MCP) Tasks Extension proposal SEP-2663 (created 2026-04-27, Final) says the status MUST NOT be applied to other errors. A tool call that returns a result with `isError: true`, for example, is reported as `completed`. Later protocol changes are found in the current specification and its changelog.